Someone writing a code-migration agent wants to tell it how many seconds have passed on each turn. The loop sends two kinds of messages, the opening task and later tool output, and it isn't obvious where the number should sit in each.

Anthropic's elapsed-time clock, measured on the Claude API with Claude Opus 5.5, has a placement for both. The clock is whole seconds in the form `[elapsed 252s]`, and it always ends the newest `user` message. On the first request, it is a text block of its own that follows the task. When the newest `user` message carries tool results, the clock is appended to the text of the last tool result, after a blank line:

```text
Test run finished: 41 passed, 2 failed.

[elapsed 252s]
```

With several tool results in one message, the last one's text is where the clock goes.